Finding outdated or unmaintained package versions across many Pulumi stacks calls for a cross-stack audit: for one specific package, which stacks in the Pulumi organization use it, and which version does each one have? The Pulumi plugin in the Claude plugin marketplace includes a skill that tracks exactly this information, and its name is `package-usage`.